**We've got plenty of runners showing as available, but the queue keeps getting older. What would the oncall-kit example make of that?**

It would look for a scheduler deploy. In the correlation table of the fictional runner-infra triage reference in Anthropic's oncall-kit, climbing queue age with a normal available-runner count, combined with a scheduler deploy in the same window, usually means a scheduler regression. Capacity exists but isn't being assigned to jobs. The suggested step is to propose rolling back the scheduler deploy, and in the kit's design a human decides what to do. The row records the pattern as seen once, in the invented incident INC-113. Both conditions matter, since the row pairs the queue symptom with the deploy.